`autoMode` is the Claude Code setting for adding your own allow and deny rules to the auto mode classifier. A related key, `autoMode.classifyAllShell`, turns off the Bash and PowerShell rules in your `permissions.allow` while the auto mode classifier reviews commands. Both keys go only in user settings (`~/.claude/settings.json`) or in managed settings deployed by your organization.